Claude Platform OAuth, the service behind signing in with Claude and Linked billing, is in beta, and its interface is not fixed. Three things can change while the beta lasts: the endpoints, the parameters, and the behavior. Anthropic also warns that this prerelease software might not be suitable for production use, so an integration built today may need updates before the beta ends.